# Decision guide: is it an authorization problem in the Sentry triage quickstart?

The Sentry triage quickstart in `anthropics/claude-quickstarts` connects a Claude Managed Agent to Sentry's hosted MCP server with an OAuth credential held in a vault. Several symptoms resemble an authorization failure, and its `skill.md` separates them.

**Did setup report `invalid`?** `./agents/setup.sh` ends by running `oauth_setup.py` for the browser consent and prints a `credential: validation status` line. An `invalid` status means the SSO/custom-scheme limitation.

**Did `mcp_authentication_failed_error` appear on the first run?** The likely cause is the same: the organization rejects the user-bound MCP OAuth token because of SSO enforcement or a similar policy. The org-issued token that it would accept needs the `Sentry-Bearer` scheme, which the vault cannot send.

**Did that error appear after runs that used to work?** Then token refresh probably failed, because the grant was revoked or the upstream session lapsed. The `mcp-oauth-validate` probe shows the failing step. Archive the credential and re-run `./agents/setup.sh`.

**Is there a 403 from Sentry inside a tool result?** Either the grant lacks the skill, so approve **Inspect Issues & Events** and **Seer**, or the organization rejects user-bound tokens.

**Is the error `mcp_egress_blocked_error`?** This concerns networking: `allow_mcp_servers: true` is missing from the environment's `networking`. Restore it and re-run setup.

**Is only Seer missing?** Seer, which supplies root-cause analysis, being unavailable is not an auth failure. The organization may not have enabled it, the plan may not include it, repository/code mappings may be absent, or the issue category may be unsupported. The quickstart's agent tries once per run and labels the rest **Model hypothesis** instead of retrying.